The backend of a language-tutoring app fails over from one Claude model to another when the primary is unavailable. Its developer wrote a special request builder for the fallback: it trims the history and removes the settings tied to earlier reasoning, in case the second model objects.

With preserved thinking on the Claude API, that builder should go. Send every model the same `messages`, including the `thinking` blocks. Keep the beta header and the `block_binding` field in place across the switch too. A change of `model` never fails the prefix check (the test that the conversation before a thinking block is unchanged), and the API leaves out any block that the current model cannot read.

One exception exists. A model that doesn't accept mid-conversation `role: "system"` messages, such as Claude Sonnet 5, gets requests without those messages, while the stored history retains them.